**`client_secret_post` in a vault credential (Claude Managed Agents, Ruby SDK)**

`"client_secret_post"` is the `type` value used in the `token_endpoint_auth` hash shown here, which carries the OAuth client secret of an `mcp_oauth` credential in a Claude Managed Agents vault. The secret itself is the `client_secret` key beside that type. In Ruby, the nesting runs from `auth` to `refresh` to `token_endpoint_auth`, so the secret is not a direct key of `auth` or of `refresh`.

```ruby
refresh = {
  token_endpoint: "https://slack.com/api/oauth.v2.access",
  client_id: "1234567890.0987654321",
  scope: "channels:read chat:write",
  refresh_token: "xoxe-1-...",
  token_endpoint_auth: {
    type: "client_secret_post",
    client_secret: "abc123..."
  }
}
```